**How MCP handles large data**

The Model Context Protocol (MCP), an open standard that defines how LLMs communicate with external systems, has features for working with large amounts of data. Response streaming prevents timeouts on large data operations. The protocol also supports pagination, filtering, and partial responses so that large datasets are handled efficiently. These claims come from Anthropic's article "What is Model Context Protocol?", dated October 31, 2025.